**`ant auth login` and the Anthropic Rust SDK**

`ant` is Anthropic's command-line tool, and its `ant auth login` command saves the user's login to the active profile by default.

```sh
ant auth login
```

The Anthropic Rust SDK can use that saved login. Its builder's `build` method treats the active profile as the last fallback of its credential search, after the profile named by `ANTHROPIC_PROFILE` and after a workload identity. The search runs only if neither `ANTHROPIC_API_KEY` nor `ANTHROPIC_AUTH_TOKEN` is set.